# Worked example: a CDC pipeline and access to a cloud provider

Suppose a developer is building a streaming application on Confluent Cloud and has added the Streaming Skills Plugin from the Claude plugin marketplace on claude.com. The plugin is aimed at streaming application developers, and its coverage spans Schema Registry and the Kafka and Flink client libraries. The developer has two tasks, and each matches the description of one skill.

**Task 1: build the pipeline.** The developer wants a Change Data Capture (CDC) pipeline that feeds a data lake. The matching skill is `confluent-cloud-cdc-tableflow`, which sets up CDC pipelines on Confluent Cloud from end to end. Its listing names three building blocks:

- Debezium source connectors
- Flink, for transformation
- Tableflow, for data lake integration

If the developer works with Avro, the skill supports that format. It also supports JSON_SR.

**Task 2: reach the cloud provider's resources.** The developer also wants Tableflow to reach resources at a cloud provider, which the listing abbreviates as CSP. This matches `confluent-cloud-provider-integration`. The skill walks a user through setting up a Confluent Cloud provider integration and validating it. The purpose of the integration is to let fully-managed connectors and Tableflow reach CSP resources through a short-lived assumed identity.

Tableflow appears in both descriptions. For `confluent-cloud-cdc-tableflow` it is the component that integrates the pipeline with the data lake. For `confluent-cloud-provider-integration` it is one of two things, alongside fully-managed connectors, that gain access to cloud provider resources through the integration.